**Adaptive thinking and prefix check tests**

Adaptive thinking (`"type": "adaptive"` in the Claude API's `thinking` parameter) lets a model such as `claude-opus-5-6` skip thinking on an easy prompt, or on any given turn. This affects tests of the prefix check, the preserved thinking check that content before a thinking block is unchanged. A session without thinking blocks proves nothing, so choose prompts that make Claude think and assert that the first response contains a `thinking` block. Skipped turns also lower the number of thinking blocks and of `input_transformations` entries (returned with the beta header `thinking-binding-controls-2026-08-01`).